**The system prompt Anthropic published for Claude Opus 4.8: which products is it for, and what's the direct link?**

It is the system prompt that Claude Opus 4.8 uses on claude.ai and in the Claude apps. The text appears in the system prompts release notes on platform.claude.com, and the anchor `#claude-opus-4-8` takes you to this model's entry. The full link is https://platform.claude.com/docs/en/release-notes/system-prompts/overview#claude-opus-4-8.

If you're reading it for ideas on writing your own prompts, there is a separate page for that purpose, "Prompting Claude Opus 4.8", which covers behavioral differences and prompting patterns specific to the model: https://platform.claude.com/docs/en/build-with-claude/prompt-engineering/prompting-claude-opus-4-8.